**How to lay out a baseline-only eval for the report builder**

With `/claude-api build-eval`, the first thing you measure is your Claude-powered app as it stands. A variant is one version of the app under test, and each variant gets its own directory, which the eval report builder reads. For a first run there is one variant, the baseline.

1. **Name the directory `baseline`.** The builder accepts that exact name, or `v<N>` such as `v1` and `v2` for later variants. Any other name is skipped silently.

2. **Have the runner write `results.jsonl`.** The runner is the script that sends each input through the app and grades the output. This file carries the per-case scores, perf metrics and tags. If it is missing, the report has no data at all.

3. **Have the runner write one trace per case and repetition**, at `traces/<id>_rep<k>.json`. Each is the transcript of that case. Without traces you lose click-through and cannot audit behaviour.

4. **Reference any input artifacts from the results row.** If a case starts from an image or screenshot, save it as a sidecar file and point to it in the row's `attachments` slot so that the report shows it inline. Files that the app produces are referenced the same way, but from the trace turn.

The resulting layout is small:

```
baseline/
  results.jsonl
  traces/
    <id>_rep<k>.json
```

That completes a baseline-only eval. `results.jsonl` and `traces/` are required in every variant directory, so later variants have them too. The files that describe a change, namely `change.md`, `change.patch` and the before/after snapshot pairs, belong to non-baseline variants. They start to matter when a `v1/` directory appears, whether you create it or `/claude-api hillclimb` does.